**Admin-only Zoom operations**

The Zoom plugin's authorization-patterns reference marks seven operations "N/A" in its user scope column, meaning they require admin-level scopes and cannot be done with user-level OAuth:

- List all users: `user:read:admin`
- Create user: `user:write:admin`
- Get any user's meetings: `meeting:read:admin`
- Create meeting for others: `meeting:write:admin`
- List any user's recordings: `recording:read:admin`
- Delete any recording: `recording:write:admin`
- Access any user's phone: `phone:read:admin`

The partner-built plugin lives in the anthropics/knowledge-work-plugins repository.